A background shell command in Claude Code can be ended automatically on macOS or Linux. This happens when the session has been idle for 30 minutes, with neither a turn nor a subagent running, and the operating system signals critical memory pressure. To keep such commands alive, use Claude Code v2.1.193 or later and set the environment variable `CLAUDE_CODE_DISABLE_BG_SHELL_PRESSURE_REAP` to `1`. Windows provides no memory-pressure signal, so setting it there has no effect.

```bash
export CLAUDE_CODE_DISABLE_BG_SHELL_PRESSURE_REAP=1
claude
```